**What goes into a single entry of the runs list in skill-creator's benchmark.json?**

Each element of `runs[]` is one individual run result from Benchmark mode in Anthropic's skill-creator skill. It carries `eval_id`, the numeric eval identifier; `eval_name`, a human-readable name that skill-creator's viewer uses as the header for that eval; `configuration`; `run_number`, an integer (1, 2, 3...); and `result`, a nested object with the run's measurements. The example in `schemas.md` adds a per-run `expectations` list, whose items have `text`, `passed` and `evidence`, and a per-run `notes` list. A shortened entry:

```json
{
  "eval_id": 1,
  "eval_name": "Ocean",
  "configuration": "with_skill",
  "run_number": 1,
  "result": {"pass_rate": 0.85, "passed": 6, "total": 7},
  "expectations": [
    {"text": "...", "passed": true, "evidence": "..."}
  ],
  "notes": ["Used 2023 data, may be stale"]
}
```